When a question about FINNY comes up during work in Claude, the user can search FINNY's help center and open an article to read in full. That access to help content is provided, alongside campaign lists, campaign results and prospect uploads, by the FINNY connector listed in the Claude marketplace.